**Q: I own two separate Claude organizations. If I allowlist our custom desktop extension in one, can the other use it too? And would outside companies be able to use it?**

No on both counts. A custom desktop extension (an MCP Bundle, or `.mcpb` file, that you upload yourself) is scoped to your specific organization when you add it to the desktop extension allowlist. It can't be used across other organizations, so allowlisting it in your first organization doesn't give it to your second one or to an unrelated company. The allowlist, which controls the extensions members can use in Claude Desktop, is available to Owners and Primary Owners of Team and Enterprise plans.